**Our team runs Claude Code on both Macs and Windows PCs. What do we do when `claude daemon stop` says the process is still running?**

The fix depends on the platform, and either message means the old supervisor (the background service behind agent view, in research preview) wasn't stopped. On macOS or Linux, `is still running after SIGKILL` calls for waiting until the process exits; if it never does, restart the computer. On Windows, `supervisor (pid=<pid>) is still running` means you end the process yourself:

```bash
taskkill /PID <pid>
```

Afterwards, on any of these platforms, run `claude agents` in your shell to start a new supervisor.